The monthly bill is the sticking point for a genealogy site that has Claude transcribe and summarize old family letters. Users upload scans and get an email when the summaries are ready, so nobody sits watching a spinner, yet the backend pays full price for each call.

Work like this suits the Message Batches API, which processes Messages API requests at 50% of standard prices. The discount comes with asynchronous processing. The site submits a batch of requests first, checks on it later, and fetches the results only after processing has ended. Most batches complete within 1 hour, and the maximum is 24 hours.

In the Go SDK the flow is three calls on `client.Messages.Batches`: `New` to submit, `Get` until `ProcessingStatus` equals `anthropic.MessageBatchProcessingStatusEnded`, then `ResultsStreaming` to read. A feature that needs an immediate reply stays on the standard Messages API at standard prices.